X.Y numbering is the convention that the project-artifact skill (anthropics/claude-plugins-official) uses for pull requests on a project status page. `X` goes up when a PR is blocked on the previous stage, and `Y` numbers PRs that can land in parallel within one stage. PR `2.0` therefore needs all of stage 1 merged, while `1.1` and `1.2` go alongside `1.0`. Because the numbers carry the dependency order, the skill tells Claude not to draw a DAG (directed acyclic graph).